Student-facing text, investigation prompts and discussion questions from OpenSciEd may not be copied word for word into a science lesson plan and have to be rewritten as original content. What Claude is asked to take from the materials instead is the unit's anchoring phenomenon and driving question, the lesson's investigative phenomenon or question, where the lesson falls in the unit storyline, the foregrounded SEP(s) and CCC(s) (science and engineering practices, crosscutting concepts), and any specific routines or activity structures. Both the six-item list and the prohibition are in Anthropic's `k12-lesson-plan-creation` skill, part of the k12-teacher-skills repository.